**Session Join Pattern (Zoom plugin)**

The Session Join Pattern is an example file in the Zoom plugin, a partner-built Claude plugin kept in Anthropic's knowledge-work-plugins GitHub repository. It shows complete working code for joining a session with the web Zoom Video SDK, imported from the `@zoom/videosdk` package. The example lists three prerequisites: Video SDK credentials from the Zoom Marketplace, a JWT (JSON Web Token) generated server-side, and a modern browser. The browser versions it names are Chrome 80+, Firefox 75+, Safari 14+ and Edge 80+.

```javascript
import ZoomVideo, { VideoQuality } from '@zoom/videosdk';
```